Two Claude API requests that each generate 700 tokens take the same 700 tokens from the output tokens per minute (OTPM) limit, even when one was configured with a much higher output setting than the other. OTPM works in real time on generated tokens only. For that reason, rate limits give a developer no cause to avoid a higher `max_tokens`, written `MaxTokens` in C# and Go and `maxTokens` in Java and PHP.